**Q: If Anthropic edits the domains registered to our Claude for Government tenant, would we hear about it, or do we have to spot it ourselves?**

Your tenant's admins get an email. Claude for Government release 2026.09.24.1 added a message to a tenant's admins that goes out when Anthropic staff change the tenant's registered domains. The email lists the domains before the change and the domains after it, so you can compare the two lists and see which domains were added or removed. The recipients are the tenant's admins, so ask one of them if you don't hold that role.